AI training at TAMKO Building Products, the Kansas-based roofing shingle maker, is scaled to how deeply an employee works with the tools. The basics take two hours, while people building with Claude Code get about 40 hours. CEO David Humphreys said the company also holds lunch and learns every two weeks and a monthly session for its most advanced users.